**`YUVRawDataI420` buffer accessors (Zoom Video SDK for Linux)**

`YUVRawDataI420` is the Zoom Video SDK Linux class that handles raw YUV video in I420 format. It offers the pixel data in two forms. `GetYBuffer()`, `GetUBuffer()` and `GetVBuffer()` each return one plane, while `GetBuffer()` returns the full YUV buffer and `GetBufferLen()` returns its length. A further accessor, `GetAlphaBuffer()`, returns an alpha channel, which the Zoom plugin's Linux API reference in anthropics/knowledge-work-plugins marks as optional.

```cpp
virtual char* GetYBuffer() = 0;
virtual char* GetUBuffer() = 0;
virtual char* GetVBuffer() = 0;
virtual char* GetAlphaBuffer() = 0;      // Optional alpha channel
virtual char* GetBuffer() = 0;           // Full YUV buffer
virtual unsigned int GetBufferLen() = 0;
```